**Sahil Sanghvi on Claude Mythos**

Sahil Sanghvi, Vice President of AI Engineering at Booz Allen, said in Anthropic's October 6, 2026 article that "Mythos was surprising in its ability to reason across boundaries rather than only identify isolated code issues." In his account, Claude Mythos helped connect application behavior, configuration, identity, permissions and deployment context into coherent security hypotheses. Work also went from discovery to remediation faster than his team expected, with the model helping to draft fixes and assemble evidence for the engineers who owned the affected systems.